**One question in, one merged result list out**

In a hybrid retrieval-augmented generation (RAG) pipeline, something has to take a user's question, hand it to the semantic index and the lexical index, gather both sets of results, and turn them into a single list with a ranking algorithm. Claude Academy's "Claude with Amazon Bedrock" course assigns that job to a Python class named `Retriever`. It sits in front of the embedding-based `VectorIndex` and the keyword-based `BM25Index` and acts as the coordinator between them.